To watch connection quality in a Windows Zoom meeting from one C++ object, that object needs a meeting service to query and a way to receive meeting events. The Zoom plugin for Claude (directory `partner-built/zoom-plugin`, repository `anthropics/knowledge-work-plugins`) shows such an object in its Windows Meeting SDK service-quality guide. It gets events by deriving from `IMeetingServiceEvent`, and it keeps the `IMeetingService*` passed at construction as `m_meetingService`. A developer who uses it has to add the remaining required methods of that interface. The example class is called `QualityMonitor`.

```cpp
class QualityMonitor : public IMeetingServiceEvent {
public:
    QualityMonitor(IMeetingService* meetingService) 
        : m_meetingService(meetingService) {}
```